**My Bedrock call with a user profile ID succeeded. That proves the ID is valid, right?**

*I've shipped plenty of API integrations, and normally a bad reference gets rejected. I was planning to use a successful Claude response as my attribution test.*

That test won't tell you what you want. On Amazon Bedrock, and equally on Vertex AI, a successful response doesn't confirm that the ID you sent matches a user profile, the record that stands for your end customer.

Take care where the ID originates instead. `POST /v1/user_profiles` returns a `uprof_` ID, which you store on your customer record and send from there. Also link your AWS account (or your Google Cloud project, for Vertex AI) to the organization holding the profiles before sending IDs. On Bedrock, only certain models and endpoints take the ID; elsewhere it can return a 400.